**Not enabled status on a Claude Tag custom connector**

**Not enabled** in a custom connector's **Access from** table means that no allow rule sends the credential yet. It is a status to look for if Claude reports that it can't use the credential. An admin finds the table by opening the connector from the **Claude's connectors** tab in **Organization settings > Claude Tag**, where custom connectors sit under **Custom hosts**. Clicking **Enable** and confirming fixes it.